**Q: Okay, so my listener in the email-agent demo (claude-agent-sdk-demos) has spotted a newsletter. How do I actually archive it or tag it? And what ID do I hand over?**

Use the email actions on `ListenerContext`, the `context` object that every TypeScript listener handler in Anthropic's email-agent demo receives. There are seven, all async and all returning `Promise<void>`:

```typescript
archiveEmail(emailId: string): Promise<void>;
starEmail(emailId: string): Promise<void>;
unstarEmail(emailId: string): Promise<void>;
markAsRead(emailId: string): Promise<void>;
markAsUnread(emailId: string): Promise<void>;
addLabel(emailId: string, label: string): Promise<void>;
removeLabel(emailId: string, label: string): Promise<void>;
```

For `emailId`, the demo's example passes the `messageId` field of the `Email` object, as in `await context.addLabel(email.messageId, "client-sent");`. Following that pattern, archiving your newsletter is `await context.archiveEmail(email.messageId);`.